A data analyst is checking whether Claude Code requests fail or get declined more often at particular effort settings. His chart has a large group of rows with no setting recorded, and he has been filling those in with a guessed default.

He should stop filling them in. In Claude Code's OpenTelemetry export, the events `claude_code.api_error` (a failed API request) and `claude_code.api_refusal` (a response with `stop_reason: "refusal"`) both have an `effort` attribute, which records the effort level applied to the request. The attribute is absent when Claude Code sends no effort level at all, for example on a model that doesn't support effort. A missing value therefore means that no level was sent, and a guessed one would misstate the request.

The accurate chart gives those rows their own "none sent" group. Both events also carry `model`, so he can see which models that group contains.